Someone who opens a Smart Report with findings attributed to individual members gets in as an organization admin, as a delegate (permitted to run reports on a limited scope), or as a member with whom the report was shared. The Compliance API labels these routes `"admin"`, `"delegate"` and `"share_recipient"`, and also defines `"unspecified"`. The label sits on `claude_insights_report_attribution_viewed` activities in the optional field `admission_arm`, which is missing from older events that predate its introduction.